"Organization not allowed on this computer" is a message in standard Claude Desktop that people can see when other accounts are blocked. It means a Code session or a task tried to start in an organization that isn't allowed. Some versions word it differently: Claude Desktop from 4.23118.0 and before 6.6395.0 shows "Couldn't verify your sign-in" for the same situation.